Cleaning out a crowded downloads folder, a doctoral student in genetics finds a file named "sharing rules" and nearly deletes it as a finished exercise. She made it in AI Fluency for Scientists, the beta course on Claude Academy, during the lesson "Decide what data you can share with AI." The file lists the kinds of material she handles and marks each as share it, change it first, ask first, or don't share it, as suggested by Claude and corrected by her. She should keep it. The course tells learners to store the file where they can find it, because they give it to Claude later in the course. She moves it to a folder that she will remember.